**Order of operations on Helm: can I deploy the MCP tunnel first and add registry credentials for our custom images afterward?**

No, the credentials come first. When a Claude Enterprise MCP tunnel runs images that you built to trust a TLS-intercepting forward proxy's certificate authority (CA), those images come from your own registry. The Helm deployment needs a pull Secret for them, listed under `imagePullSecrets` in `values.yaml`, and that Secret has to be created before you deploy.

While you're in `values.yaml`, set `repository` and `digest` for each image you rebuilt: `gateway.image` for `tunnel-gateway` and `tunnel.client.image` for `tunnel-client`. Then render the chart and check that your digests appear on the images.